`BetaMessageParam`, from `anthropic.types.beta` in the Claude Python SDK, types the history in a test of kept thinking after compaction (beta). Each reply is appended with its full `content`, so its thinking blocks go back to Claude Fable 5.1. The same four constants feed every call, the compaction request included.

```python
from anthropic.types.beta import BetaMessageParam, BetaThinkingConfigParam

MODEL = "claude-fable-5-1"
SYSTEM = "You help plan a recipe app's release. Keep answers short."
BETAS = ["compact-2026-09-04", "thinking-binding-controls-2026-08-01"]
THINKING: BetaThinkingConfigParam = {
    "type": "adaptive",
    "block_binding": {"prefix_mismatch_behavior": "error"},
}
history: list[BetaMessageParam] = [
    {"role": "user", "content": "What are the main entities in the app's data model?"}
]
first = client.beta.messages.create(
    model=MODEL, max_tokens=8192, system=SYSTEM,
    betas=BETAS, thinking=THINKING, messages=history,
)
history.append({"role": "assistant", "content": first.content})
```